Two places were named as the new home for a beta product in Anthropic's Claude changelog on December 2, 2026: Claude on the web and the Claude desktop app. The product moving there was Claude Science. Its rollout inside Claude was under way at that date, and Anthropic said that the other route, the standalone Claude Science app, would be closed to access.